**How Effort Shapes Claude's Work in Claude Code**

The effort level in Claude Code is a setting that controls how much work Claude does on a request: how long it thinks, how many files it reads and how much it verifies. Lydia Hallie, a member of technical staff on the Claude Code team, described its behavior in the July 7, 2026 article "Choosing a Claude model and effort level in Claude Code."

Effort sets how far Claude is willing to go, which differs from how far it must go. Claude's plan changes as results arrive. If step 1 of a three-hypothesis debugging plan finds the bug, Claude will typically say so explicitly, with words like "the first check found it, so the remaining checks aren't needed", and skip ahead. Users see this when task lists get revised mid-run.

Higher effort makes Claude more inclined to double-check additional hypotheses or verify correctness, but Hallie writes that it generally won't artificially inflate usage on simple tasks. Anthropic's team watches closely for "overthinking" during model training because it degrades effectiveness.

Effort shapes token consumption without limiting it. The only hard cap is `max_tokens`, which truncates a response mid-stream when it is hit. Hallie calls it a blunt instrument, mostly relevant to API developers. Task budgets, or a prompt asking Claude to keep it brief, are more helpful: the model is trained to follow them as guidance and looks to conclude its tasks near the limit.

Anthropic's guidance is to use the model's default effort level for most tasks, because the default scales token usage to what most people would want to spend. Changing it is a manual override, chosen deliberately when a domain or type of work creates a strong preference for thoroughness or speed, and treated as a general preference rather than a task-by-task decision.